**Which models to run the prefix check failure test against**

The prefix check failure test finds places where code edits `system`, `tools` or earlier messages mid-conversation, edits that lead to 400 errors on Claude Fable 5.2. Run it before production traffic moves, against the model in use today: Claude Fable 5.1 or Claude Opus 5.5. A second run, against `claude-fable-5-2`, is needed by anyone using the MCP connector without pinning a server's tool list. A list that differs between requests is an edit for Claude Fable 5.2 thinking blocks, though not for blocks from Claude Fable 5.1 or Claude Opus 5.5.